TypeScript refuses to compile one line in a brewery's batch-log tool. The developer handed the result of a file fetch from Claude straight to a function that expects raw bytes:

```typescript
const result = await client.files.download("file_011CNha8iCJcU1wXNR6q4V8w");
await fs.promises.writeFile("output.txt", result); // wrong: result is a response
```

In the Claude API TypeScript SDK, awaiting `client.files.download(fileId)` on the Files API yields a response object. The file's bytes sit inside that response, and getting them out takes another `await`, this time on `response.arrayBuffer()`. Only after that second call is there something to write, hash or parse.

```typescript
const response = await client.files.download("file_011CNha8iCJcU1wXNR6q4V8w");
const content = Buffer.from(await response.arrayBuffer());
await fs.promises.writeFile("output.txt", content);
```

The fixed version runs on `@anthropic-ai/sdk` 0.119.0 or later without a beta header. Amazon Bedrock and Google Vertex AI do not have the Files API.